**Overriding the detected shell and customizing `@` search**

If a user's login shell is not the shell actually used for work, Claude Code's automatic shell detection can be overridden with an environment variable called `CLAUDE_CODE_SHELL`. For a custom command behind `@` file search, the matching option is a setting named `fileSuggestion`. Claude Code 2.0.65 is the release that introduced the two options.